**Minutes: infrastructure sync on endpoints for Claude Opus 5.6**

*Item 1: Amazon Bedrock endpoint.* The chat service calls `bedrock-mantle`. Dana pointed out that the ID `global.anthropic.claude-opus-5-6` is meant for `bedrock-runtime`, the endpoint behind the `InvokeModel` and `Converse` APIs. She will read the supported models for `bedrock-mantle`. If Claude Opus 5.6 isn't among them, the service switches to `bedrock-runtime`. The service counts tokens before sending, so support for token counting gets confirmed ahead of any endpoint change.

*Item 2: Amazon Bedrock routing.* The service's current ID uses a geography prefix. Luis explained that `global` lets AWS route requests anywhere in the world, and that staying within one geography requires that geography's prefix. Claude Opus 5.6 might not take the prefix now in use. He will check the accepted prefixes, and the switch date stays open until he reports.

*Item 3: Google Cloud.* The translation job runs Claude Opus 4.6 through a regional endpoint of Claude Models on Google Cloud (Google managed). Those regional endpoints don't serve Claude Opus 5.6. The job will move to a global or multi-region endpoint, as any migration from Claude Opus 4.6, 4.5 or 4.1 on that platform must.

*Item 4: Research agent.* Ken asked to fold the research agent into this plan. It is built on Claude Managed Agents, and the migration steps that the group is following apply to Messages API code. The agent gets its own ticket, using the Managed Agents steps for moving an agent to a new model.